A business intelligence developer at a manufacturer is asked to put Claude adoption figures next to the company's other software metrics. So far an admin has been pasting screenshots of Claude's admin charts into a monthly slide, which nobody can filter or chart over time.

Because the company is on a Claude Enterprise plan, the Analytics API fits. It gives programmatic access to the same usage and engagement metrics available in Claude's analytics dashboard, so the developer can pull the data into the company's own dashboards or reporting tools.

Before writing any code, he needs access from the organization's Primary Owner, the only person who can enable the Analytics API and create a key for it, with the `read:analytics` scope, in Organization settings > API.